**Revising a saved note across sessions**

Notes in Claude's memory can be revised after they are first written. In a Claude Cookbook tutorial published May 22, 2025, Claude Sonnet 4.6 kept its code review notes in `/memories/review.md` and returned to that file in a later conversation, changing it on turn 3 and again on turn 4. Each change came back with the message "File /memories/review.md has been edited successfully". The edits were made with the `str_replace` command of the memory tool, the file-based feature that preserves what Claude learns between conversations.